Lucía is setting up a dedicated frontend reviewer in Claude Code. She is used to her audit instructions coming in only when needed in her main conversation, and she assumes the reviewer will treat the ones she names for it the same way.

It works differently for a custom subagent, which is a delegate defined by a markdown file in `.claude/agents`. Skills listed in its `skills` field are preloaded: they are loaded in full when the subagent starts, not on demand as in the main conversation. With this frontmatter line, both skills are loaded whenever she delegates to the reviewer:

```yaml
skills: accessibility-audit, performance-check
```

Order matters during setup. Lucía should first make sure both skills exist in her `.claude/skills` directory, and then create the subagent or add the field to an existing agent's file.